**How to write a quality listener modeled on the Zoom plugin's `QualityMonitor`**

These steps follow the C++ `QualityMonitor` example in the Windows Meeting SDK service-quality guide, part of the Zoom plugin for Claude (`partner-built/zoom-plugin` in anthropics/knowledge-work-plugins).

1. Declare `class QualityMonitor : public IMeetingServiceEvent`. Give it a constructor that takes an `IMeetingService*` and keeps it in a member called `m_meetingService`.

2. Override the real-time callback. It reports the component type (audio, video or share), a `ConnectionQuality` level, the user concerned, and whether the direction is sending (`uplink` is true) or receiving. The example logs an alert naming the user whenever the level is at or below `Conn_Quality_Bad`, and a comment marks that spot as a place to trigger a UI notification:

```cpp
void onUserNetworkStatusChanged(
    MeetingComponentType type,
    ConnectionQuality level,
    unsigned int userId,
    bool uplink
) override {
    if (level <= Conn_Quality_Bad) {
        std::cout << "[ALERT] Poor network quality for user " << userId << std::endl;
        // Could trigger UI notification here
    }
}
```

3. Add a private helper that turns `ConnectionQuality` enum values into readable labels. A switch statement covers all seven values, and anything else falls back to "Unknown":

```cpp
const char* QualityToString(ConnectionQuality q) {
    switch (q) {
        case Conn_Quality_Unknown:   return "Unknown";
        case Conn_Quality_Very_Bad:  return "Very Bad";
        case Conn_Quality_Bad:       return "Bad";
        case Conn_Quality_Not_Good:  return "Not Good";
        case Conn_Quality_Normal:    return "Normal";
        case Conn_Quality_Good:      return "Good";
        case Conn_Quality_Excellent: return "Excellent";
        default: return "Unknown";
    }
}
```

4. Implement the other methods that `IMeetingServiceEvent` requires. The example does not write them out and leaves only a comment in their place.